**Q: I've used plenty of CRM integrations, and the gaps are what usually bite. What in AI CRM by MakeBox deals with operations that the connection can't perform?**

The component for that is makebox-crm-api. In the Claude marketplace listing for the AI CRM by MakeBox plugin, it has two jobs: it chooses a tool that is available in the current MakeBox CRM connection, and it explains unsupported operations. The choice is tied to the current connection, so it draws on the tools available there. The second job answers your concern directly, since unsupported operations are what it is meant to explain. The plugin works with an authorized CRM (customer relationship management) location through MakeBox MCP.